**`Couldn't start the session — EUNKNOWN: unknown error, uv_spawn`**

This message comes from Claude Code versions before v2.1.212 on Windows. Those versions used only Windows PowerShell 5.1 to start the background service that hosts background sessions, so any machine where Group Policy blocked PowerShell 5.1 failed, even with PowerShell 7 installed. Upgrading to v2.1.212 or later is the fix. On earlier versions, run this in a separate terminal first, then start the background session again:

```bash
claude daemon run
```

The service then runs in that terminal's foreground and lasts only while the terminal stays open.